At a regional museum, three teams share one Claude account: one builds an audio-guide script writer, another a donor-letter drafter, and a third an exhibit label translator. Their keys sit in a single undifferentiated list, and the IT lead keeps a spreadsheet to guess which project spent what and who should be allowed to touch which key.

Workspaces replace that spreadsheet. Anthropic added Workspaces to the Developer Console (console.anthropic.com) on September 10, 2024. They let an organization group API keys, track usage by project, set custom spend limits or rate limits, and control access with user roles. The IT lead can give each museum project its own Workspace, group that project's API keys there, set a custom spend limit for the experimental translator, and use roles to control access.